Two kinds of scope require preparation in a Claude Enterprise organization before anyone creates the key that will carry them. If the program will use `read:analytics`, the organization needs access to the Claude Enterprise Analytics API beforehand. If it will use Compliance API scopes, someone must first turn on the Compliance API. With the relevant step done, you can go on to create the Enterprise Admin API key, the credential for APIs that manage the organization.